**Side by side: `list(...).autoPager()` and `streamStreaming(...)` for Managed Agents in Java**

The Java SDK reads a Managed Agents session's events in two ways, both on `client.beta().sessions().events()`.

| | `list(session.id()).autoPager()` | `streamStreaming(session.id())` |
|---|---|---|
| Gives you | the events recorded for the session | live events over SSE |
| Typical shape | a for-each loop | try-with-resources around a for-each loop (direct iteration needs SDK 3.3.0+) |
| Used alone for | polling | following a session as it runs |
| Role in a reconnect | supplies past ids for deduplication | is opened first, buffers, and is iterated last |

The listing call therefore has two uses. Alone, it is the whole polling pattern:

```java
for (var event : client.beta().sessions().events().list(session.id()).autoPager()) {
    System.out.println(event.type() + ": " + event);
}
```

In a mid-session reconnect, the same call is nested inside the stream's block. The order is to open, then list, then tail:

```java
try (var stream = client.beta().sessions().events().streamStreaming(session.id())) {
    for (var past : client.beta().sessions().events().list(session.id()).autoPager()) {
        // remember this event's id; answer an ask with no confirmation and no result
    }
    for (var event : stream) {
        // skip ids already remembered; leave on an idle status other than requires_action
        if (event.isAgentMessage()) {
            event.asAgentMessage().content().forEach(block ->
                block.text().ifPresent(textBlock -> System.out.print(textBlock.text())));
        }
    }
}
```

The two snippets also print different things. The poll writes each whole event next to its type. The tail loop, once an event has cleared the duplicate check, narrows it with `isAgentMessage()` and `asAgentMessage()`, goes through the content blocks, and writes the text of each block whose `text()` is present.